Apprentices on a locksmith training site sometimes word a question badly and get declined. The site's handler appends "Sorry, let me rephrase" and carries on from the declined reply's `id`.

With message threads, the Claude API beta (header `message-threads-2026-08-12`) that stores conversations on the server, that handler is wrong. When a response has `stop_reason: "refusal"`, don't continue the thread: the API might already hold the refused turn, and a continue request can't remove it. Send a new request with `"thread": {"type": "create"}`, `system`, `tools`, and a conversation that leaves out or rephrases the turn that led to the refusal.

One case is different. If the refused response contains a `compaction` block, it was the conversation summary that was refused. The API stored nothing, and this recovery doesn't apply.